"Why is remote video not showing?" and "How do I render self-view / peer video?" are common questions from Zoom Video SDK developers. The suggested answer stresses listening for events, `peer-video-state-change` and `user-added` among them, and favors `attachVideo()` and `detachVideo()` where they are supported, namely on Web. The partner-built Zoom plugin for Claude calls this event-driven rendering in its reference "Forum-Derived Top Questions (Video SDK)".